Review comes before the change in three tasks that Anthropic gives as examples. Promotional emails are presented as a list to check before they are deleted in bulk. Activity logs for sales calls, drafted after calendar attendees are matched to Salesforce contacts, wait for the user's notes and approval before anything gets created. A Google Drive reorganization, with duplicates and old files flagged, is approved by the user. These are example uses of Claude in Chrome.